**If I run the value-creation command from Anthropic's private-equity plugin without naming a company, Claude is supposed to ask me which one, right?**

That's right. The value-creation slash command, which belongs to the private-equity vertical plugin in Anthropic's anthropics/financial-services GitHub repository, builds a post-acquisition value creation plan and covers both cases in its instructions to Claude:

```
If a company name is provided, use it. Otherwise ask the user for the target company details.
```

When you supply a name as the argument, which the command hints at with `"[company name]"`, Claude is told to use that name. When you leave the argument out, Claude is told to ask you, and the request is for the target company's details.